`latest` is the default for the `version` field of a `skills` entry in Claude Managed Agents (beta), where each entry attaches a package of domain expertise to an agent. An entry written without `version` therefore resolves to `latest`, as this one does:

```json
{"type": "anthropic", "skill_id": "pdf"}
```

Setting the field to a specific version pins the skill there, and that works for Anthropic pre-built skills and custom skills alike.